**Q: TypeScript Agent SDK: my prompt generator yields message two immediately after message one. How can it know Claude has finished the first answer?**

Share a promise between the generator and the loop that reads the output. In the Claude Agent SDK, the generator awaits the promise before its second `yield`, and the `for await` loop over `query()` resolves it when the result message, which ends a response, arrives:

```typescript
import { query, type SDKUserMessage } from "@anthropic-ai/claude-agent-sdk";

let firstResponseDone!: () => void;
const firstResponseFinished = new Promise<void>((resolve) => {
  firstResponseDone = resolve;
});

async function* messages(): AsyncGenerator<SDKUserMessage> {
  yield {
    type: "user",
    message: { role: "user", content: "Explain what a message queue does." },
    parent_tool_use_id: null,
  };
  await firstResponseFinished;
  yield {
    type: "user",
    message: { role: "user", content: "Give one example." },
    parent_tool_use_id: null,
  };
}

let responses = 0;
for await (const message of query({ prompt: messages() })) {
  if (message.type === "result") {
    responses += 1;
    if (responses === 1) {
      firstResponseDone();
    }
  }
}
```

The check `message.type === "result"` releases the second message, so Claude answers it in a separate response.